A consultant serves three retailers whose catalogs are organized differently, and she must fit each one to the same shopping assistant.

The backend guide for Claude Commerce Agents (anthropics/commerce-agents) maps three common models onto families (records with options), variants and plain products. With parent and child records where the parent is not purchasable, the parent is the family, each child is a variant, and a standalone product is plain. In a shopping feed, where every row is a purchasable SKU and siblings share a group key, she synthesizes the family: a prefixed group key as its id, the first row's title and image, and options collected from the rows. A row with no group is plain. Where a product shell always has variants, a one-variant product is served as plain, under the variant's id with no options.